**How to find archived vaults with the Anthropic Terraform provider**

The `anthropic_beta_vaults` data source of the Anthropic Terraform provider (`anthropics/anthropic`, currently in public beta) returns a list of vaults through its read-only `items` attribute. These steps narrow that list to the vaults that have been archived.

1. Point the configuration at the official source address, `anthropics/anthropic`, and run `terraform init` to install the provider from the Terraform Registry.

2. Set `include_archived = true`. This step matters because the argument defaults to `false`, and with the default the archived vaults never appear in the results. The other two arguments, `betas` and `max_items`, are also optional and can be left out here.

3. Filter on `archived_at`. This string attribute records when a vault was archived and is null for a vault that has not been archived, so a non-null value identifies an archived one.

```hcl
terraform {
  required_providers {
    anthropic = {
      source = "anthropics/anthropic"
    }
  }
}

data "anthropic_beta_vaults" "with_archived" {
  include_archived = true
}

output "archived_vaults" {
  value = [
    for v in data.anthropic_beta_vaults.with_archived.items :
    { id = v.id, archived_at = v.archived_at }
    if v.archived_at != null
  ]
}
```

The output above uses two of the six read-only attributes on each entry of `items`. The other four, `display_name`, `metadata`, `created_at` and `updated_at`, can be added to the object in the same way. Both `created_at` and `updated_at` are strings holding timestamps in RFC 3339 format.